An 8.2-point gain in mean F1 cost 2.8 times as much per run, and a 3.9-point gain cost 1.8 times as much, when Anthropic searched a large Python corpus for planted defects on Claude Managed Agents. Both figures are measured from Claude Opus 5.5 working alone at `medium` effort. The model delivering them was Claude Fable 5.2, also alone and tested ahead of its release: `high` effort (0.909, $563 USD) produced the larger gain, and `low` effort (0.866, $357 USD) produced the smaller one.